**The four deployment paths of `build-mcp-server`**

`build-mcp-server`, the entry skill in the `mcp-server-dev` plugin, uses the results of its discovery phase (questions about the use case, asked before any code is written) to recommend a deployment path for a Model Context Protocol (MCP) server. It chooses one of four: remote Streamable HTTP, MCP apps, MCP Bundles (MCPB), or local stdio. The skill then scaffolds the server to match the recommended path.